**I'm new to Cove and used to scrolling through one long chat. What actually happens when I ask it a question, and can I bring in my own material?**

In Cove, the visual AI workspace built on Claude models, each session takes place in a workspace instead of a single chat thread. When you ask a question, the AI streams its answers into that workspace in the form of cards, which are the individual elements that hold content. You can add cards of your own containing text, tables, images, webpages and PDFs. Each element you add becomes shared context between you and the AI, so a PDF or webpage you bring in is material that both of you can work from.